**Dropping the script file from a hook**

To validate tool use in a Claude Code plugin without shipping a script, the author writes the criteria straight into the hook's configuration as a prompt for an LLM:

```json
{"type": "prompt", "prompt": "...", "timeout": 15}
```

The script-based alternative points to a file that has to exist alongside the configuration:

```json
{"type": "command", "command": "bash validate-bash.sh"}
```

Either entry goes in a `"hooks"` array next to a `"matcher"` (for example `"Bash"`) under an event such as `"PreToolUse"`. The plugin-dev hook migration guide calls the first form a prompt hook and the second a basic command hook.